**Integration test plan: provoking `thread_not_found` on purpose**

Scope: our client for message threads, the Claude Messages API beta (header `message-threads-2026-08-12`) where a continue request sends new messages and the previous response `id`. Each scenario targets a known cause of the 404 `thread_not_found`. Content scenarios can trigger it rather than always doing so, so assert on recovery.

**Caller identity**
1. Continue from a different organization or workspace than the creator's.
2. Continue as another user or service account.
3. Create with a workspace key (legacy), then continue with another key. The thread stays with the original key.
4. On Claude Platform on AWS, sign with credentials for an IAM role or IAM user other than the creating one.

**`passthrough` user profile ID**

5. Add, change or omit the ID relative to the create request. The client must send one ID on all requests or on none. For a mistaken ID it must correct the value and retry, because replaying can lose earlier thinking blocks.

**Turns with nothing to continue from**

6. Let the thread expire.
7. Cut a tool call off with a low `max_tokens`. The API serves that response but doesn't store it.
8. On the Claude API, continue from a response written by a fallback model.

**Content**

9. Send the first image into an image-free conversation.
10. With async tools, send a `tool_result` with `status: "running"`, then a later result for that call.
11. Continue after a response containing a `compaction` block, and send a `compaction` block that has a summary.

For scenarios 6 to 11, the client should replay its full copy in a new create request.